Tracking a maintenance deadline in the IP Counsel plugin (`ip-legal`) means recording what kind it is, when it falls due, when any grace period ends, the rule it rests on, what must be done and where it stands. Those become the fields `type`, `due_date`, `grace_end`, `basis`, `action` and `status`. The values are computed, and they are refreshed on `--report` and `--audit` runs. Anthropic's `/ip-legal:portfolio` skill, in the claude-for-legal repository, keeps such entries per asset in a list named `next_deadlines`.